**I assumed the runner process handles all network traffic for a self-hosted Claude Code session. Is that right?**

Not quite. In a Claude Code self-hosted environment, a public beta for Team and Enterprise plans, the runner spawns a child Claude Code process for each session, and that child opens its own connections. It holds the session's event stream to `api.anthropic.com`, and it makes its own outbound calls for model inference and for any git commands run during the session.

Sessions that use Anthropic-managed git add one more path: the child opens a WebSocket connection to `api.anthropic.com`, and github.com traffic from `git` and `gh` travels over it. Account for the child's connections as well as the runner's when you map outbound traffic.